Claude Cowork works as an operating layer, according to Elli Rader of Blank Metal, because "it isn't just a chat window, it's a workspace." The Chief Revenue Officer gave Anthropic three reasons. Connectors to Salesforce, Slack and M365 meant Claude could operate inside actual business workflows. Skills meant solutions could be packaged and shared org-wide. The Excel and PowerPoint add-ins met people inside tools they were already using. Blank Metal keeps returning to one test: can the model operate inside existing workflows, or does it create another context switch?